**Four distinctions in the estate-and-tax-brief skill**

Anthropic's Claude for Financial Advisors plugin includes a skill, estate-and-tax-brief, that compares a household's estate plan with how its accounts are titled and who is named as beneficiary. Its instructions separate four pairs of things that look alike.

| One thing | The other | How the skill treats them |
|---|---|---|
| Plan structure | Estate platform's balance sheet | The plan structure from Step 2 goes to the titling-compare subagent as "intended". The balance sheet shows what is on file, so none of it goes on that side; values that stand in for the custodian join the Step 4 account data as "actual". |
| Two systems agreeing | One system standing in for another | Agreement is a cross-check, and substitution is not. |
| A beneficiary that no system reported | A reporting system that shows none on file | The first is missing data, and only the second is a flag. |
| A per-document insight | A cross-system mismatch | The brief keeps them separate. |

Each distinction changes what the advisor sees. Values on the actual side travel exactly as returned, labeled with their system. Where just one system reported on an account, its name sits next to the value in the **Actual titling / beneficiary** cell, and the brief does not present the value as confirmed.

An unreported beneficiary is handed to the subagent as missing and never as "none". The account comes back marked "can't compare — actual" on its beneficiary instead of raising a missing-beneficiary flag.

Per-document insights are internal to a single estate document. An unsigned document is therefore a Step 2 observation, whereas an account titled against what the plan intends is a Step 5 comparison.